**Font instructions in `<frontend_aesthetics>`**

On fonts, `<frontend_aesthetics>` (Anthropic's sample system prompt for frontend design with models such as Claude Opus 4.5 and Claude Opus 4.6) gives Claude this bullet:

```text
- Typography: Choose fonts that are beautiful, unique, and interesting. Avoid generic
fonts like Arial and Inter; opt instead for distinctive choices that elevate the
frontend's aesthetics.
```

Its list of things to avoid names the overused families as Inter, Roboto, Arial and system fonts. The closing paragraph adds a further warning to Claude: it still tends to land on common picks across generations, with Space Grotesk as the named example.